**The two skills in the B12 plugin, compared**

B12 is a plugin listed in the Claude marketplace on claude.com. It contains two skills, meaning two separately named capabilities that come with the plugin. One creates a B12 website, and the other changes a B12 website that is already live.

| | Website Generator | B12 Website Editor |
|---|---|---|
| Identifier | `website-generator` | `b12-website-editor` |
| Purpose | Create a B12 website | Edit and improve a live B12 website |
| Starting point | A brief description of the user's project or business | A B12 site that is live |
| Method | AI builds the site from the description | Claude uses its browser access in Claude Cowork |

Website Generator works from text. The user has to supply a short account of the project or business before the skill can create anything. According to the B12 listing, the result is a "professional, engaging, and user-friendly website" that arrives in seconds, and that description of quality and speed is the listing's own claim.

B12 Website Editor works through a browser. Inside Claude Cowork, Claude can take screenshots, scroll, click, and type directly into the B12 editor, and it applies design changes by those means.

The conditions attached to each skill differ accordingly. For `website-generator`, the stated requirement is the description that the user provides. For `b12-website-editor`, the subject is a live B12 site, and the work relies on Claude's browser access in Claude Cowork.